**Q: The third-party notices in the anthropics/skills repo reprint the GPL for FFmpeg, and it uses the phrase "Corresponding Source". What does that cover?**

THIRD_PARTY_NOTICES.md in anthropics/skills reproduces the GNU General Public License v3.0 (GPLv3) as the license for FFmpeg 7.0.2. For a work in object code form, meaning any non-source form, GPLv3 defines "Corresponding Source" as all the source code needed to generate, install, run (for an executable work) and modify the work. Scripts that control those activities count too.

Two things are excluded. One is the work's System Libraries, a separately defined category tied to operating system components, compilers and interpreters. The other is general-purpose tools or generally available free programs that are used unmodified in those activities and are not part of the work.